**An onboarding checklist step that no longer applies**

The onboarding checklist at a warehouse-inventory software company says to give every new engineer a developer role in the forecasting project through the Claude Console. Since the team began calling Claude through its cloud provider, that step has had nowhere to happen.

On Claude Platform on AWS and on Claude Models on Google Cloud (Anthropic managed), the right to call the API in a workspace (a separate project area in an organization) comes from the cloud provider's identity and access management, or IAM. Members and workspace roles such as Workspace Developer aren't assigned on these two platforms, and that holds inside the Claude Console too. The checklist should point to IAM instead. On AWS, that means policies naming the workspace's Amazon Resource Name (ARN). On Google Cloud, it means IAM roles granted on the project.